# What must come before what: ordering rules for a manual sandbox stop

Several actions in a manual sandbox stop on self-hosted Claude Managed Agents depend on an earlier one.

**Pause, then stop.** Pause the session's own agent, which can be a coordinator, before stopping its sandbox. If the agent isn't paused, a new sandbox can make the same tool call again.

**List, then identify.** On Kubernetes, the dispatcher starts sandboxes and deletes a session's sandbox minutes after the session ends. The usual lookup then comes back empty, so the `Terminating`-pod procedure begins with `kubectl -n cma get pods -l anthropic.com/role=sandbox -o wide`, which shows pods and nodes.

**Identify, then kill.** Run `kubectl -n cma logs <pod> -c fetch | grep "assigned session"` for each `Terminating` pod, and add `--previous` after `fetch` when there is no output. A pod with no ID after both tries is treated as belonging to your session. Decide whether to copy files, since `/workspace` can go with the pod. Only then run `kubectl -n cma exec <pod> -c worker -- /bin/sh -c 'kill -KILL -1'`, because in the wrong pod it ends another session's work.

**Kill, then recheck.** List the pods once more to see whether `Terminating` has cleared. A matching name may belong to a new pod.

**Power off, then delete the node.** This applies when the pod is still `Terminating` and waiting isn't possible. The costs fall on the whole node: its other pods end, their commands can run again, and all its sessions wait for the node's repair or deletion.

**Credentials last.** Both procedures close by revoking and replacing every credential within the sandbox's reach, for example the environment key of a worker that polls for work. The server API key lets code unpause agents. The `Terminating`-pod procedure already force-stops the work item and replaces credentials, so skip those two steps of the regular procedure afterward.